Streaming, retrying requests, handling errors, and OpenTelemetry tracing all have built-in support when Claude API calls go through an official language client. Type safety and an interface that follows the language's idioms come with it. These capabilities belong to each of Anthropic's client SDKs, the general-purpose Messages API clients for Python, TypeScript, C#, Go, Java, PHP, Ruby, and the beta Rust SDK.